A controller at a crypto trading firm reaches the end of the month and finds that the account used to pass token-for-token trades through still holds a small balance. The two sides of each trade were priced slightly differently, and the gaps added up. She keeps her books in TRES Finance and works with Claude Code.

The TRES Finance plugin for Claude Code, published in the GitHub repository anthropics/claude-plugins-community, includes a skill for this job, named `tres-asc845-swap-reprice-skill`. It reprices the legs of swap transactions in TRES Finance under ASC 845, the accounting standard on Nonmonetary Transactions, so that swap clearing accounts net to zero. A leg is one side of a swap: the asset going out or the asset coming in. The skill sits in the plugin's `skills/` folder and requires the TRES Finance MCP connector.